# How to use prompts and resources from a local MCP server in TypeScript

The Anthropic TypeScript SDK includes helpers that convert Model Context Protocol (MCP) values into the types that the Claude API expects, so you write less conversion code. There are four under `@anthropic-ai/sdk/helpers/beta/mcp`. This guide uses `mcpMessages`, `mcpResourceToContent` and `mcpResourceToFile`; the fourth, `mcpTools`, handles tools.

**1. Connect to the server.** `Client` and `StdioClientTransport` come from separate paths of `@modelcontextprotocol/sdk`.

```typescript
import Anthropic from "@anthropic-ai/sdk";
import {
  mcpMessages,
  mcpResourceToContent,
  mcpResourceToFile
} from "@anthropic-ai/sdk/helpers/beta/mcp";
import { Client } from "@modelcontextprotocol/sdk/client/index.js";
import { StdioClientTransport } from "@modelcontextprotocol/sdk/client/stdio.js";

const anthropic = new Anthropic();
const transport = new StdioClientTransport({ command: "mcp-server", args: [] });
const mcpClient = new Client({ name: "my-client", version: "1.0.0" });
await mcpClient.connect(transport);
```

**2. Send a server prompt to Claude.** Fetch the prompt by name, wrap its messages with `mcpMessages`, and call the beta Messages method.

```typescript
const { messages } = await mcpClient.getPrompt({ name: "my-prompt" });
const response = await anthropic.beta.messages.create({
  model: "claude-opus-5-6",
  max_tokens: 1024,
  messages: mcpMessages(messages)
});
```

**3. Put a resource inside a message.** Read it by URI, then place the converted value in the `content` array beside your own text.

```typescript
const resource = await mcpClient.readResource({ uri: "file:///path/to/doc.txt" });
await anthropic.beta.messages.create({
  model: "claude-opus-5-6",
  max_tokens: 1024,
  messages: [
    {
      role: "user",
      content: [
        mcpResourceToContent(resource),
        { type: "text", text: "Summarize this document" }
      ]
    }
  ]
});
```

**4. Or upload a resource as a file.** The read is the same, and the converter and destination change.

```typescript
const fileResource = await mcpClient.readResource({ uri: "file:///path/to/data.json" });
await anthropic.files.upload({ file: mcpResourceToFile(fileResource) });
```

Steps 3 and 4 are the two uses of a resource: `mcpResourceToContent` produces message content, and `mcpResourceToFile` produces the `file` argument of an upload.